**Can a Claude for Government tenant administrator change who holds the Primary Owner role in an organization?**

Yes, with one exception. Open the organization from the tenant Organizations page by clicking its name, which puts you in its admin view acting as an Owner, then go to its Users page. There you can grant the Primary Owner role to someone or remove it from them.

The exception is an organization that manages its own billing account. For such an organization, a tenant administrator can't grant or remove the Primary Owner role this way, so check how the organization's billing is managed if the option isn't available to you.